**When I stop a work item through the Claude API, do I just get an empty success response?**

You get the work item back. The beta Stop Work endpoint, `POST /v1/environments/{environment_id}/work/{work_id}/stop`, returns a `BetaSelfHostedWork` object. That object is the work resource: it represents one unit of work in a self-hosted environment, the kind of item that an environment worker polls for and executes in a self-hosted sandbox. In the example 200 response its `type` is `"work"`, and it includes fields such as `id`, `state`, `environment_id`, `stop_requested_at` and `stopped_at`. Your client should therefore parse the response body as a JSON object and not treat the call as returning nothing.